The owner of a print shop approves a week of prompt experiments on her order-intake bot, which reads customer emails through the Claude API and fills in job tickets. She expects a jump in correctness. The developer checks the existing eval results and sees the current prompt already at 96%.

That week is a hillclimb: repeated rounds of changes, each scored against the same eval. When the baseline sits around 95% or above, the eval has little headroom and cannot tell strong variants apart on quality. A hillclimb over it will mostly move cost or latency.

Cheaper or faster tickets are still a useful result, so the work can go ahead. The developer should tell the owner before round one that the likely gains are in spend and response time, rather than explaining a flat quality score afterwards.